# Runbook: rolling out a new system prompt to live compacted conversations

**Scope.** Claude API conversations on `claude-opus-5-5` that use compaction (beta, `compact-2026-09-04`), send thinking blocks back, and keep turns after the compaction block, the block that holds the API-written summary.

**Risk.** Thinking in those kept turns depends on three conditions holding together: compactions since the thinking was produced all ran on a model with preserved thinking, the kept turns follow the summarized messages directly and unchanged, and `system` and `tools` stay fixed. The only exception to the last is an unreferenced tool marked `defer_loading: true`. A prompt rollout breaks the third condition.

**Procedure for each conversation**

1. With the old `system` and `tools` still in place, compact the whole conversation. Leave no turns out, so that none are kept.
2. Send the new `system` or `tools` on the next request.

**Do not switch early.** The compaction request runs the prefix check (the test of thinking blocks against the conversation that produced them) on the thinking it carries. A changed `system`, changed `tools` or an edited message can therefore fail the compaction request itself. The `prefix_mismatch_behavior` setting governs the outcome.

**Lighter option.** When the rollout only adds an instruction or alters the available tools, leave both parameters alone and append the change to `messages`.

**If a conversation was switched without step 1.** The compaction block is still accepted. A later request may use a different `system`, different `tools`, or another model that supports on-demand compaction. What is exposed is the kept thinking, which fails on the first later request that sends it, so look there for the failure.